Lucia, a QA tester, starts a long task in Claude Code and then switches tabs, flipping back every minute to see whether it has finished. Her teammate just glances at a busy marker on his tab, which she never gets.

That marker is the terminal progress bar. While Claude works, Claude Code reports an in-progress state to the terminal, which can show it on the tab or in the taskbar. The Boolean `terminalProgressBarEnabled` controls it, defaults to `true`, and appears in `/config` as **Terminal progress bar**.

Claude Code reports the state only in ConEmu, Ghostty 1.2.0 or later, and iTerm2 3.6.6 or later, so Lucia should check her terminal and its version. Anyone who doesn't want the indicator can switch it off in any settings file:

```json
{
  "terminalProgressBarEnabled": false
}
```